**Keeping or replacing half-typed text when a mod's pane redraws**

A user may be halfway through a line when a Claude Code mod, a plugin that draws interface such as panes, draws its pane again. Their typing survives as long as one prop stays constant between runs of the `ui.render` hook: the `value` on the `Input` text field. A JavaScript hook that always passes `value: ''` leaves the in-progress text alone. When the mod wants to overwrite what the user typed, it hands the `Input` a `value` that differs from the one it passed before.